A Claude Code cloud session is a session of Claude Code that runs on cloud infrastructure rather than on the user's own computer. The code it works with comes from the user's GitHub repositories. Its counterpart is the local session, which runs on the user's machine in Claude Desktop, a terminal or an IDE.